`agent.agent.version` is an optional Number on the `anthropic_beta_deployment` resource of the Anthropic Terraform provider, and it selects which version of the agent gets deployed. When it is omitted, the deployment pins the latest version at two moments: when the deployment is created and when `agent.agent.id` changes. Removing the attribute from a configuration keeps the current version.

```terraform
agent = {
  agent = {
    id      = "agent_011CZkYpogX7uDKUyvBTophP"
    version = 2
  }
}
```